The chat assistant of a dry-cleaning chain has been pinned to `claude-sonnet-4-6` for its text answers. Customers now want to send snapshots of garment care labels, and the developer assumes that this forces a move to a newer model generation. It does not, because Claude vision, a stable feature, supports that model.

Six 4.x models accept images:

- `claude-opus-4-8`
- `claude-opus-4-7`
- `claude-opus-4-6`
- `claude-opus-4-5-20251101`
- `claude-sonnet-4-6`
- `claude-haiku-4-5-20251001`

Two of the IDs end in a date suffix, which belongs in the `model` string as written. The developer keeps the existing `model` value and adds an `image` content block to the user message, with a base64, URL or Files API `file_id` source. On Amazon Bedrock and Claude Models on Google Cloud (Google managed), only the base64 source is available.